# Questions a cost owner asks about Claude Managed Agents session budgets

These answers apply to Claude Managed Agents, which is in beta. A session budget caps the session's list cost through the field `max_list_cost`.

**What unit is the cap in?**
Cents. A value of "500" means $5, and "2000" means $20.

**We set a cap of "2000" and now think it was too generous. Can we tighten it?**
Yes. A replacement cap may be lower or higher than the current one. The only floor is what the session has already used. If it has consumed $6.00 of list cost, "900" is accepted and "600" is not, because the new value must be strictly greater than the consumed amount.

**Is the field spelled the same in every SDK?**
No. Java and PHP write `maxListCost`, while C# and Go write `MaxListCost`.

**A session stopped at its cap. What gets it moving?**
Either kind of budget update. Replace the cap with one above the consumed list cost, or remove the budget by passing `"budget": null`. The paused work resumes automatically in both cases.

**Can we remove the cap for an afternoon and restore it later?**
No. Removal goes in one direction only. To give the session more room for a while, raise the cap and lower it again afterward, staying above the consumed cost.

**A developer forgot the budget when starting a session. Can we attach one now?**
No. A non-null `budget` is accepted only on a session that currently has one, so the budget must be supplied at creation.